**Should we turn off automatic updates for Claude Desktop in Claude for Government? I've always assumed managed fleets should disable them.**

That depends on who distributes the updates. If your agency distributes Claude Desktop updates itself, take three steps:

1. Block automatic updates on the Config page of the Claude for Government web portal.
2. Lock that setting.
3. Add the profile key given in the Claude for Government documentation.

In every other case, leave automatic updates on. Being a managed fleet is not the deciding factor. Make the decision as part of planning your fleet deployment.